`skills/code-review/SKILL.md` isn't discovered by Claude Managed Agents (beta), because the `skills` directory sits outside `.claude`. When a session that mounts a GitHub repository starts, the scan for skills covers only the `.claude/skills` directory at the repository root. A `.claude/skills` directory located somewhere else, for instance inside a package subdirectory, isn't announced to the agent at that point either. Those nested skills aren't lost entirely: they can still surface when the agent reads files under that subtree.